Constraints written into a Claude Tag task steer Claude, but they don't restrict it from performing a specific action. Anything typed to Claude in Slack goes into its working context, and there it can be forgotten or overridden. For actions Claude must not take, enforcement belongs outside the conversation, in controls like repository permissions, branch protection rules and required checks.